No request from Inference hooks (Claude Enterprise) ever carries signatures from both an old and a new signing secret, so there is no overlap period to count on. The replacement takes effect at once and is displayed a single time, and its predecessor becomes unretrievable. Even so, for a brief period the AI security server may see requests signed with the earlier secret and has to cope with them. The cutover starts from **Rotate secret** under **Request signing**, a button labeled **Generate secret** when no secret exists yet.